**`access_token`, `token_type`, `expires_in` and `scope` in a grant response**

These four fields make up the example success response from an OAuth authorization server that has accepted a workload authorization grant, the short-lived JWT Anthropic sends to identify a Claude Managed Agents agent and its organization:

```json
{
  "access_token": "eyJhbGciOiJSUzI1NiIs...",
  "token_type": "Bearer",
  "expires_in": 300,
  "scope": "tickets:read"
}
```

`token_type` marks the token as a bearer token, `expires_in` is `300` here, and `scope` is `tickets:read`. No refresh token appears among the fields. The feature is in beta and has to be requested.